**Q: Can I check how many credits we've used in AthenaHQ through its Claude plugin? I believe that's supported.**

That's correct. Credit usage is part of what the AthenaHQ plugin for Claude calls account context. This capability covers four things: accessible websites, date ranges, authorized user lookups and credit usage. Account context sits beside the plugin's three other key capabilities, which are analytics, workspace management and content workflows. AthenaHQ itself is a platform for measuring and improving how brands appear across AI answer engines. The plugin's access extends only to the organization and websites available to the authenticated AthenaHQ account.